A podcast network's ops dashboard should show how each Cowork session ended, but the developer's single request returns the opening 100 messages instead of the closing ones.

The Compliance API's local session messages endpoint (Claude Enterprise only, for sessions on users' machines) returns messages oldest first by default. Passing `order=desc` reverses that, and `limit` defaults to 100 with a maximum of 1,000:

```bash
curl --fail-with-body -sS \
  "https://api.anthropic.com/v1/compliance/apps/sessions/local/clls_01HxKpLmNoPqRsTuVwXyZaBc/messages?order=desc&limit=20" \
  -H "x-api-key: $ANTHROPIC_COMPLIANCE_ACCESS_KEY" \
  -H "anthropic-version: 2026-10-21"
```

For more, send the response's `next_page` value back as `page`. A page can end early when the response reaches its size limit, so fewer than `limit` messages doesn't signal the end; only a `null` `next_page` does. If a very large session returns a 400 saying the page is too large, don't retry it. Read that session oldest first from its first page, with a client request timeout of at least 5 minutes.